**`Cannot add marketplace "<name>": its source doesn't match its extraKnownMarketplaces entry in user or managed settings`**

Claude Code gives this error when you add a marketplace, a catalog of plugins, and the `name` in its `marketplace.json` already has an `extraKnownMarketplaces` entry in your user settings or managed settings. `extraKnownMarketplaces` is the setting where marketplaces are declared. The source you supplied differs from the one that entry lists, so Claude Code refuses the add and registers nothing.